A privileged header does nothing for a contract summary pasted somewhere the header won't protect it. To avoid quietly adding such a header and then assisting with that paste, Claude is told to raise a flag whenever the destination appears to fall outside the privilege circle. The user can then pick a legal-only privileged version, a sanitized version suited to the broader channel, or both. The instruction sits in the stakeholder-summary skill of the commercial-legal plugin, in Anthropic's claude-for-legal GitHub repository.